**Q: We've always opened the HTTP GET endpoint and called `resources/subscribe` to hear about changes on an MCP server. Does that still work on 2026-07-28?**

Not on that revision. Model Context Protocol (MCP) specification revision 2026-07-28 replaced the HTTP GET endpoint, `resources/subscribe` and `resources/unsubscribe` with one method, `subscriptions/listen` (SEP-2575). The response to that POST request is a single long-lived stream, and the server's change notifications reach the client over it. The stream is opt-in: it carries the server-to-client change notifications of the types that the client chose. For resources, the relevant types are `resourceSubscriptions` and `resourcesListChanged`, and there are also `toolsListChanged` and `promptsListChanged`.